Some knowledge work takes real time because it means pulling from many sources, making sense of them, and producing something finished. A weekly KPI brief assembled every Monday morning from connected tools and left in a shared folder is one case. A pre-fundraise competitive landscape drawn from a dozen vendor sites is another, as is a themed findings doc made from customer call transcripts. Folder access, connectors, skills, and scheduled runs fit this work, so Anthropic's "The Founder's Playbook: Building an AI-Native Startup" assigns it to Claude Cowork.